**Decision guide: is the Pinecone notebook the right starting point?**

Suppose a developer wants Claude to answer questions from a collection of text records and plans to keep those records in Pinecone, a vector database. The Claude Cookbook has a matching Python example: "Retrieval-augmented generation using Pinecone", by Alex Albert, dated February 18, 2024. Retrieval-augmented generation (RAG) means looking up relevant stored information and having Claude answer with it.

**It fits if the goal is to connect Claude with Pinecone data.** RAG and semantic search, which finds texts by similarity of meaning, are the two subjects it covers.

**It fits if the whole pipeline is still to be built.** The notebook begins with raw text and ends with an answer. A dataset is embedded (converted to vectors) using Voyage AI's embedding model, the embeddings go into a Pinecone index, information is retrieved from that database, and Claude responds to questions using the retrieved material.

**It fits if no data is ready yet.** Sample data is supplied in the form of an Amazon products dataset with over 10,000 descriptions, downloaded as `amazon-products.jsonl`. Lines that fail to parse are skipped, the remainder becomes a pandas DataFrame, and the `text` column supplies the strings to embed.

**Expect to work with three services.** The embeddings come from Voyage AI, storage and retrieval from Pinecone, and the answers from Claude. Each needs its own API key, held in `VOYAGE_API_KEY`, `PINECONE_API_KEY` and `ANTHROPIC_API_KEY`; the Voyage and Pinecone keys are free.